**Checking one telemetry destination's setup and latest deliveries in the Claude API**

When an organization needs to know how a single telemetry destination is configured, what state it is in, and how its most recent deliveries went, one Claude API request reads all three. A telemetry destination is an OpenTelemetry destination registered for the organization. The caller places the destination's ID in the path and uses `GET`, which is the Retrieve a Telemetry Destination operation:

```
GET /v1/organizations/telemetry_destinations/{destination_id}
```